Benchmarking is covered by four tools in one subscription-analytics plugin on the Claude marketplace. Three names start with the same word: `benchmarks`, `benchmarks_segmented` and `benchmarks_metadata`. The fourth, `account_retention_for_benchmarks`, puts that word at the end. The plugin that provides them is ChartMogul, through ChartMogul's MCP server.